**The tunnel we hit by mistake has several Helm installs under different names. I was going to reuse my `mcp-tunnel` command as is to get their CA fingerprints. Good enough?**

Not as is. When you clean up after correcting a Claude Enterprise MCP tunnel's domain or ID, print each certificate authority (CA) fingerprint with that install's own name. `mcp-tunnel` is the name the Helm commands use by default, and an install with another name needs its name substituted. You need the fingerprint of your corrected install plus one for every install of the wrong tunnel, and stopped installs belong on that list. If any of them prints the same fingerprint as yours, your CA stays on the wrong tunnel.